# Worked Example: Locating a Handoff Memo in the legal-clinic Plugin

Suppose a student at a law school clinic wants the memo written for one case at the end of spring 2026. The clinic uses the `legal-clinic` plugin (Claude for Law School Clinics) from Anthropic's claude-for-legal repository on GitHub. The path can be worked out from three conventions.

**Step 1: the directory.** End-of-semester case handoff memos are kept under `handoffs/`, with a folder for each semester and a memo for each active case:

```
handoffs/
├── _README.md
└── [YYYY-semester]/
    ├── _summary.md
    ├── [case-id].md
    └── ...
```

**Step 2: the semester folder.** Folder names follow the pattern `[year]-[spring|summer|fall]`. Valid examples are `2026-spring`, `2026-summer` and `2026-fall`. Spring 2026 therefore gives `handoffs/2026-spring/`.

**Step 3: the file name.** A memo is named for the case's case_id, the identifier found in `deadlines.yaml` or in the intake record. Using that identifier keeps the memo's name consistent with the case's other files. The student looks up the case_id in either place and substitutes it into the path:

```
handoffs/2026-spring/[case-id].md
```

**A variation.** If the question were broader, such as which cases changed hands that semester and who passed them to whom, the right file would be a different one in the same folder. Each semester folder contains `_summary.md`, a rollup across cases that shows what transitions and from whom to whom:

```
handoffs/2026-spring/_summary.md
```

The folder thus holds one `_summary.md` alongside one `[case-id].md` file per active case.